Your own tasks are where to confirm which Claude model and effort setting fit your workload. Published numbers can point toward a candidate, but a benchmark that anyone can access may have been part of what a model learned from. For that reason Anthropic asks readers to take its measured cost and quality comparisons as a guide and to check them on their own work. This advice covers the benchmark results in the Claude Platform guide "Optimizing for cost and intelligence."